**Why the default model started at a different effort than configured**

A default model in Claude Desktop on 3P (third-party) can start at an effort level other than the one an administrator configured, because that model does not offer the requested level. The app steps down to the closest level beneath the request. If nothing sits beneath it, the model's lowest level is used, so a request for `low` on a model whose levels begin at `medium` yields `medium`. This substitution rule belongs to the managed-configuration key `defaultModelEffort`, supported since version 2.110.0.